For a quick preflight check or a debugging pass on a macOS app that uses the Zoom Video SDK, the partner-built Zoom plugin in Anthropic's knowledge-work-plugins repository points to a checklist described as taking 5 minutes. It is the only item in the Operations part of the `zoom-video-sdk-macos` skill, and the file is called `RUNBOOK.md`.